# Four assumptions that break a plugin inventory report

Inventory reports built on the Plugins API (Claude Enterprise organizations only, excluding those with HIPAA readiness enabled) usually lean on `reach`, `components`, and `content_scan`. The `reach` field rates how far a version extends on members' machines and beyond, as `remote`, `privileged`, or `contained`. The `content_scan` field carries the result of content scanning. These four shortcuts produce wrong rows.

**"No components means nothing to review."** The `components` list skips monitors, LSP servers, workflows, and app settings. `reach` counts everything the version declares, those four included. A version with an empty list can be `privileged`, and it can be `remote` if something else it declares makes it so. Sort by `reach`.

**"A missing `reach` is the lowest level."** A `null` appears when the version was stored before components were recorded, or when a skill's `SKILL.md` or a command file could not be read and reach could not be determined. Give these rows their own "unclassified" bucket, apart from `contained`.

**"An unreadable file always yields `null`."** An MCP server or CLI declaration still makes the version `remote`. Without one, today's rules produce `null` or `privileged`. They never produce `contained` for a version with an unreadable `SKILL.md` or command file.

**"`warn` means the scanner found only a minor issue."** In claude.ai, a version whose scan failed can be allowed, and the API can then show `completed` with `warn`. The response carries no marker for this, so each `warn` row is either a true warning or an allowed failure. Label the column accordingly. A report also cannot detect that someone allowed a version that read `warn` already, since that action changes nothing in `content_scan`.